**After moving to Claude Opus 5.6 with thinking `display: "summarized"`, our stream watchdog kills requests during long reasoning. It counts only visible content as activity. What's going on?**

On Claude Opus 5.6 and Claude Sonnet 5.6, thinking summaries don't stream while the model is thinking. If a `thinking` block gets a summary at all, it arrives once that block's thinking has ended. A watchdog waiting for readable text can therefore see nothing for the whole stretch.

Change what counts as activity in the Messages API stream: treat `thinking_delta` events with an empty `thinking` string as progress until the summary comes. That keeps the client from timing out. Don't wait on a summary for every block either, since a block might not get one.